**Q: Most of our people stay inside their seat allowance. Is there still a dollar figure for how much usage involves each skill?**

Use `attributed_list_price` from the Claude API's Get Skill Usage endpoint, `GET /v1/organizations/analytics/skills` (Claude Enterprise plan, API key with `read:analytics`). It is the list-price, or rate-card, value of the member requests attributed to a skill, however those requests were funded. Seat-covered usage counts here, unlike in `estimated_overage_spend`, which reflects overage only. Don't reconcile the number against what you paid: it is undiscounted and does not tie to billed spend or to your organization's spend reporting. It draws on Claude Code, Cowork and Office Agent requests, with nothing from claude.ai chat, and it is a decimal string in cents for USD.